**Q: I've built API integrations for years, so agents are what interest me. Does Claude Academy's Amazon Bedrock course get into Claude Code or Computer Use at all?**

Both appear in the Agents module of the Claude Academy course "Claude with Amazon Bedrock". That module has seven lessons. It opens with "Claude Code in action", followed by "Enhancements with MCP servers" (MCP stands for Model Context Protocol), "Parallelizing Claude Code" and "Automated debugging". Two lessons then deal with Computer Use: "Computer Use" and "How Computer Use works". The closing lesson is "Qualities of agents". In the course outline, Agents sits right after the Model Context Protocol module and its quiz, and just before the final assessment.